# Briefing: backends and list items for memory stores on Amazon Bedrock

**Context.** The Memory Stores API, a beta part of Claude Managed Agents for Amazon Bedrock, is served under `/anthropic/v1/memory_stores`. Memory stores, the memories within them and memory versions are its three resource kinds. Two of its types describe the store itself: the backend and the list item.

**What a backend is.** `BetaManagedAgentsMemoryStoreBackend` states where a memory store's memories are kept. It is "set on create and never changed," so a store has the same backend for as long as it exists.

**The managed backend.** The backend type resolves to one object:

```
BetaManagedAgentsMemoryStoreBackend = BetaManagedAgentsManagedMemoryStoreBackend
```

That object has the field `type: "managed"`, and three things hold for it:

- The service manages the memories.
- No S3 bucket is supplied by the user.
- Nothing is mounted in the sandbox.

**What a list item is.** When memory stores are listed, each `memory_store` on Amazon Bedrock comes back as a `BetaManagedAgentsBedrockMemoryStoreListItem`. This object has only a limited set of fields and is not the full store. Among the fields that it leaves out are `description`, `metadata` and `backend`.

**How the two connect.** Since `backend` is absent from the list item, listing stores does not show where a given store keeps its memories. A caller who wants that value, or the store's `description` or `metadata`, retrieves the store by its `id`.